**Q: I want my linter to run after Claude touches a file in Claude Code, but not after every shell command. What do I filter on?**

Filter on the tool name. For the `PreToolUse`, `PostToolUse`, `PostToolUseFailure`, `PermissionRequest`, and `PermissionDenied` hook events, Claude Code compares the matcher with the `tool_name` field of the JSON input it sends to the hook. Typical values are `Bash`, `Edit|Write`, and `mcp__.*`.

This `PostToolUse` hook runs a linting script only when Claude writes or edits a file:

```json
{
  "hooks": {
    "PostToolUse": [
      {
        "matcher": "Edit|Write",
        "hooks": [
          {
            "type": "command",
            "command": "/path/to/lint-check.sh"
          }
        ]
      }
    ]
  }
}
```

A Bash call has a different tool name, so it doesn't activate this group.